# Design note: "nothing found" and "failed" are different results in an MCP tool

An MCP tool that looks up data can end in three ways: it finds something, it finds nothing, or the lookup breaks. The `get_alerts` tool of an example weather server, built with the TypeScript MCP SDK, keeps the last two apart. It takes a two-letter US state code and asks the NWS weather API for active alerts.

```typescript
if (!alertsData) {
  throw new Error(`Unable to fetch alerts for ${stateCode}.`);
}

// `alerts` is built from alertsData.features ?? []
const text =
  alerts.length === 0
    ? `No active alerts for ${stateCode}.`
    : alerts.map(formatAlert).join("\n---\n");

return {
  content: [{ type: "text", text }],
  structuredContent: { alerts },
};
```

**Failure throws.** If the weather service request comes back without data, the handler throws an `Error`. On the client side this shows up as a tool result marked as an error, which lets the model see the reason for the failure.

**Emptiness returns.** A state with no alerts is an ordinary answer. For `CA`, the handler returns the sentence `No active alerts for CA.` together with `structuredContent: { alerts }`, where `alerts` is an empty list.

**Both readers are served.** Every successful return has two parts. The model reads the text in `content`, which `formatAlert` produces by turning each alert into labeled lines. Applications take `structuredContent`, the JSON version of the same data, whose shape matches the tool's output schema. The empty case follows that rule too: the model gets a readable sentence, and an application gets a valid object whose `alerts` array has no entries.